**Claude Code marketplace: how do I allow dependencies from another marketplace?**

One of my plugins relies on a plugin published in a marketplace called `shared-tools`. Is that permission a true/false flag somewhere?

**Answer:** It's a list of names, not a flag. The top-level `allowCrossMarketplaceDependenciesOn` field in `marketplace.json` is an array of strings, and each string is the name of a marketplace whose plugins may be installed as dependencies. For your case, add the other marketplace's name:

```json
{
  "name": "my-marketplace",
  "owner": { "name": "Platform Team" },
  "allowCrossMarketplaceDependenciesOn": ["shared-tools"],
  "plugins": []
}
```

The dependency itself is declared separately, in the plugin entry's `dependencies` array, which accepts items in the `"name@marketplace"` form.